Fourteen languages, fourteen agent sessions, and one shared list of translation standards: that is release week at a mobile-game studio. The Python job currently reads the standards from disk and embeds the full text in every request.

Outcomes in Claude Managed Agents (beta) grade an agent's work against a rubric, a markdown document of criteria, and the `user.define_outcome` event accepts that rubric in two forms. Inline text, which the studio uses now, looks like `{"type": "text", "content": RUBRIC}`. For reuse across sessions, the markdown can be uploaded through the Files API and referenced by its ID.

```python
rubric = client.files.upload(file=Path("/tmp/rubric.md"))

event = {
    "type": "user.define_outcome",
    "description": "Translate the quest text into German",
    "rubric": {"type": "file", "file_id": rubric.id},
}
```

The studio uploads once, keeps `rubric.id`, and changes only the `description` for each language's session.